A gym-booking assistant gives Claude a class-schedule function and web access. Its developer has sketched two handlers, one for replies that call only the schedule function and one for replies that also request a web page.

A single handler covers both on the Claude API. A turn with only client `tool_use` blocks (calls your code runs) continues the same way as a turn that also has a deferred server tool call: results go back for the client calls alone, with unchanged tools. In the Python SDK, once `tool_results` holds one `tool_result` per `tool_use` block:

```python
if response.stop_reason == "tool_use" and tool_results:
    continuation = client.messages.create(
        model="claude-opus-5-6",
        max_tokens=4096,
        tools=tools,
        messages=[
            *messages,
            {"role": "assistant", "content": response.content},
            {"role": "user", "content": tool_results},
        ],
    )
```

Nothing in this code tests whether a `server_tool_use` block is present, and it is correct either way.